A deploy restarts the backend of a freight-pallet inventory app in the middle of an agent session. The reconnect code rebuilds the display without duplicates, but a stock lookup the agent requested just before the restart never gets a reply.

The session runs on Claude Managed Agents (beta, header `managed-agents-2026-04-01`) and uses async tools, and the app is responsible for answering those tool calls. A fresh stream carries only events emitted after it opens, so a call made before the restart is found in the event history.

For such a session, reconnecting takes one task beyond deduplication. The app opens a new stream, lists the full history to collect seen event IDs, and skips those IDs while tailing live events. It also goes through the history for calls still waiting on its answer and answers them. Marking a call as seen does not answer it.